**One call to grab transcripts for a single linked organization's desktop sessions: can the Compliance API list endpoint do that?**

No, for two reasons. `GET /v1/compliance/apps/sessions/local`, which lists local sessions (those on users' machines) for Claude Enterprise organizations, returns session metadata with no transcript content. Transcripts come one session at a time from `GET /v1/compliance/apps/sessions/local/{session_id}/messages`.

The list also covers every linked organization your key can read. It has no organization filter and no user filter, unlike the remote (cloud) session list. You narrow it by time instead, with parameters such as `created_at.gte` and `created_at.lt`. Each returned session includes `organization_uuid` and `user`, so your own code can pick out the sessions it wants.